Jonas is writing a parser for an internal admin console at an engineering consultancy, and he needs to know what shape comes back when he fetches the organization's fallback Claude Code configuration.

`GET /v1/organizations/claude_code/managed_settings/rbac_group_default`, in the beta Claude Code Managed Settings API for Claude Enterprise organizations only, returns a `BetaClaudeCodeRBACGroupDefaultManagedSettings` object with three fields. A 200 response looks like this:

```json
{
  "settings": {
    "foo": "bar"
  },
  "type": "claude_code_rbac_group_default_managed_settings",
  "updated_at": "2019-12-27T18:11:19.117Z"
}
```

The `type` field is always `claude_code_rbac_group_default_managed_settings`. The `settings` field holds the default settings document as a map, and `updated_at` gives the time of the last change. Jonas should model `settings` and `updated_at` as nullable, because each can be `null`, while `type` has one fixed value.